The finance lead at a regional hospital network has been asked to trim the recruiting budget, and the operations team keeps complaining that open roles sit empty for too long. She needs evidence that a different screening method could address both cost and speed.

The Skillfully case study published by Anthropic gives two averages. Skillfully builds job simulations powered by Claude, in which candidates show their abilities in realistic scenarios. Employers on its platform, the case study reports, saw on average a 50% reduction in hiring cycle time and a 70% decrease in the total cost to hire. Both figures are averages across Skillfully's employers as stated in the case study, so they describe typical results and do not guarantee what any one organization would see.